**Q: I keep hearing about Claude Science as if it were its own separate thing. Does it stand alone, or does it relate to Anthropic's other products?**

It is one member of a larger set. Anthropic's Claude Science product guide places Claude Science, its beta application for the digital steps of life science, inside a broader Claude product family. The guide names six other products in that family: Claude Chat, Claude Cowork, Claude Code, Claude for Microsoft 365, the Claude Platform, and Claude Managed Agents. The list is introduced with the word "including," so the guide gives these six as members of the family without saying that they are the complete lineup.